Leadfeeder, once connected to Claude, lets a user work with website visitor data by asking in plain language. Its Claude marketplace listing names five kinds of request: finding the right-fit companies that are showing interest this week, seeing what those companies viewed, enriching them with the right contacts, building and tagging lists, and checking usage. "Right-fit" refers to how well a visiting company matches the user's ideal customer.